If a connected third-party platform suggests a fund or a model for a portfolio, the suggestion should reach the advisor labelled as the platform's offer, with the platform named as its origin. Claude is instructed never to pass it off as a recommendation of its own. That attribution requirement is one of the "Reading platform analytics" rules in Claude for Financial Advisors, the Anthropic plugin that gives advisors ready-to-run workflows for Claude Cowork.